A graduate student, Kofi, is collecting apartment listings for a housing study. Some of the sites he needs deliver their content directly in the page's HTML. Others fill in the listings with scripts after the page loads. He wonders whether he needs two different approaches.

According to its marketplace listing, the Zyte Web Data plugin for Claude Code analyzes target pages and supports both kinds: static HTML and JavaScript-rendered content, via the Zyte API. Analyzing the website structure is one of the five stages that the plugin's `/scrape` command walks through, so Kofi runs `/scrape` with a site's URL and a description of the fields he wants. To explore and validate a site as a separate step, he can use the standalone skill `/scrape-spec`.